**What makes Zoom MCP meeting search useful**

Getting useful semantic meeting search, meeting assets or recording content rich in transcripts out of the Zoom MCP (Model Context Protocol) server depends on two account features. According to the OAuth setup guide of the Zoom plugin, a partner-built Claude plugin in the anthropics/knowledge-work-plugins repository on GitHub, both belong to Zoom AI Companion, and the guide treats them as prerequisites for that content. Their names are Smart Recording and Meeting Summary.